Midway through a migration, an e-commerce analytics vendor runs two OAuth servers, an old one and a new one. Only the new server handles signed tokens from agents in Claude Managed Agents, yet the requests keep arriving at the old one. The MCP server's protected resource metadata lists both, with the old server at the top.

The ordering explains the symptom. For workload authorization grants (short-lived JWTs that identify an agent, in beta and available by request), Anthropic finds the token endpoint by reading the metadata that MCP authorization defines. When the protected resource metadata names more than one authorization server, Anthropic picks the first entry.

The vendor fixes this by moving the server that accepts the grants to the first position in that list.